If the OIDC JWT exchange succeeds during Claude Platform MCP tunnel setup (research preview) and the Tunnels API still answers `403`, look at two properties of your federation rule. Its service account must belong to the workspace of the tunnel, so add it there if it is missing. Its scope must also include `workspace:manage_tunnels`.